# Self-test: five questions on Claude Opus 5.5 limits and dates

**1. A model is marked "Active (legacy)". Must traffic move off it today?**

No. Claude Opus 5.5 carries that status and remains callable. It was released on September 22, 2026, and the retirement commitment is "not sooner than September 22, 2027".

**2. Will 2 million characters of log text fit in the context window?**

By the rule of thumb, yes. Claude Opus 5.5 has a 1M-token window, equal to roughly 2.5M Unicode characters or 555k words on the tokenizer that Claude Opus 4.7 introduced. The larger figure of about 750k words per 1M tokens belongs to models from before that tokenizer.

**3. Is the 300k output option exclusive to Opus models?**

No. On the Message Batches API, with the beta header `output-300k-2026-03-24`, it covers three Sonnet models (Claude Sonnet 5.5, Sonnet 5 and Sonnet 4.6) and Claude Haiku 5.5. The Opus models that support it are Claude Opus 5.5, Opus 5, Opus 4.8, Opus 4.7 and Opus 4.6.

**4. Which current models have a later reliable knowledge cutoff than Claude Opus 5.5?**

Two of them do. The reliable knowledge cutoff is the date through which a model's knowledge is most extensive and reliable, and it is October 2026 for Claude Sonnet 5.6 and Claude Opus 5.6. Claude Haiku 5.5 and Claude Fable 5.2 share June 2026 with Claude Opus 5.5.

**5. How can an application learn the model's limits without someone copying them from a web page?**

It can call the Models API, which exposes the limits and capabilities of Claude Opus 5.5 programmatically.